The variance flag threshold in the `quote-build` skill of Anthropic's Claude for Manufacturing plugin is the level above which a gap between two sources of hours is flagged. The skill reads it from the Plant context's machining data section:

```
Variance flag threshold: <percent>
```

If that line is absent, the skill uses 15% and prints "15% — default threshold, not plant-set" wherever a flag depends on it. Separately, a value tagged `Basis: assumed` in the `Machine classes` or `Cutting data` table is still used, but it is labelled assumed on every operation it touches.